An in-house employment lawyer has been helping her company prepare to hire in another country. Over the past two weeks several things moved forward, and her project checklist no longer matches reality. She wants to know what can start now, what has slipped, and what to tackle next.

The employment-legal plugin in Anthropic's claude-for-legal GitHub repository has a skill for this, called `expansion-update`. It updates the status of an in-progress international expansion project. It returns to an open expansion tracker, the file that lists the project's items, and does three things: it recalculates what is now unblocked, flags anything overdue, and surfaces the next priorities.

The skill is meant for the moment when work has happened since the last session and the tracker needs to reflect the current state. She runs it with the country name:

```
/employment-legal:expansion-update [country name]
```